**Globs in an `ant apply` agent file, field by field**

A glob, meaning a path with a wildcard, does a different job depending on the field in an `ant apply` agent file (`ant` CLI 1.30.0 or later).

```yaml
tools:
  - ./tools/*.json
skills:
  - ../skills/*
```

Under `skills`, it references every matching Claude API skill and passes over other matches, such as a README. Under `tools`, it names YAML or JSON files whose contents are inserted into the list at that position. Matching nothing is an error in both fields, for plain paths as well as globs.